**When to use `--config` instead of `--catalog`**

`--config` is the Model Context Protocol (MCP) Inspector flag for config files written by someone else. It guarantees that the Inspector will not touch the file. Typical cases are a coworker's file, a client application's file, or a file checked into a repo. `--catalog` is the wrong choice there because it treats the path as the Inspector's own writable server list.

```bash
mcp-inspector --config ./team-repo/mcp.json
```